December 2, 2026 became the new transparency deadline under the EU AI Act after the grace period was cut to 3 months, and August 2, 2027 became the national sandbox deadline, according to Anthropic's AI Governance Currency Watch in the `ai-governance-legal` plugin. The same deal prohibited AI-generated NCII/CSAM and settled the high-risk deferrals. As of May 2026 the Council and Parliament had not yet formally adopted the final text, and the watch list asks readers to verify adoption status. These changes come from the provisional agreement of May 7, 2026 on the Digital Omnibus.